A neurologist expects collaborators at other universities to ask for her trial's samples, and she hopes to publish family trees showing how a condition is inherited. She asks what her protocol should say about information leaving the study.

Section 10.1.3, Confidentiality and Privacy, of FDA-Clinical-Protocol-Template.md addresses this. The file belongs to the clinical-trial-protocol skill in Anthropic's anthropics/healthcare repository. Among the items it suggests considering are a discussion of the circumstances in which data or samples will be shared with other researchers, and a discussion of plans to publish participants' family pedigrees, with a description of measures to minimize the chance of identifying specific families. It further suggests describing any situations in which personally identifiable information will be released to third parties, and discussing any additional features that protect confidentiality, for example use of a certificate of confidentiality.